**Q: I'm new to this. How should I word a prompt so Claude gives me a ranking that my program can read?**

The reranking prompt in the Claude Cookbook guide "Retrieval augmented generation" (July 2, 2024) is a working example. It tells Claude (`claude-haiku-5-5`) that each document is preceded by an index number in square brackets, and asks it to select only the `k` most relevant ones. The output instruction then restricts the reply to index numbers, in order of relevance, separated by commas and enclosed in `<relevant_indices>` XML tags. In the Python f-string it reads as follows, with the original spelling:

```text
Output only the indices of {k} most relevant documents in order of relevance, separated by commas, enclosed in XML tags here:
<relevant_indices>put the numbers of your indices here, seeparted by commas</relevant_indices>
```

The code maps those numbers back to the retrieved documents.